Yuki asked Claude to review her pull request a minute ago and sees no comments yet. She is tempted to post the request again in case the first one was lost.

Code Review, the managed service that reviews GitHub pull requests, shows its acceptance through a check run. After commenting `@claude review`, Yuki should look on the pull request for a check run named **Claude Code Review** with the title **Code review queued...**. That title confirms the request was accepted. It changes to **Code review in progress...** when the review starts.

If a review is already running on the pull request's latest commit, she should wait for it to finish before requesting another. If no such check run appears, she can confirm that her command was a new top-level comment on an open pull request.